**The GitHub proxy and push restrictions**

The GitHub proxy, which carries GitHub traffic for Anthropic-hosted Claude Code cloud sessions, rejects two kinds of operation: branch deletions, and pushes of anything that isn't a branch, such as a tag. Which branches a session can update is decided by GitHub itself. GitHub applies the repository's branch protection rules and rulesets to the GitHub access that the user connected. If that access can bypass a rule, the rule doesn't block the session's push.